**A ready-made bug for testing Sentry autofix**

Trying out the Sentry autofix quickstart requires an application that fails and reports the failure to Sentry. The quickstart, part of the `anthropics/claude-quickstarts` repository, includes one: a buggy checkout service built on Express and instrumented with the `@sentry/node` package. Checking out a cart that has no coupon code makes it respond with a 500 error, which the Managed Agents fixer can then work on. This service lives in the `demo-app/` directory.